**`autoCompactWindow` in subagent frontmatter**

`autoCompactWindow` is a frontmatter field for a Claude Code subagent that makes that one subagent compact its context earlier than it otherwise would. Its value is a token count of `100000` or more, written as a plain integer. Claude Code v2.1.296 or later is required. This definition sets the window to 200,000 tokens:

```yaml
---
name: log-reader
description: Reads long log files and reports the errors it finds
autoCompactWindow: 200000
---
```